An infrastructure lead at a publishing company wants to turn away sessions from people who haven't been granted access to the build fleet, and she doesn't want the other machines to try the same session afterward.

Claude Code self-hosted environments (public beta, Team and Enterprise plans) support this through the `checkout` lifecycle hook, the runner-side script that replaces the built-in clone. On Claude Code v2.1.330 or later, exiting `108` from that hook refuses the session without other runners trying it:

```bash
your-access-check || { echo "Request access first" >&2; exit 108; }
```

Here `your-access-check` stands for her own command. The session fails with `A script of this self-hosted environment refused the session`. The user sees the tail of the hook's stderr, so she keeps secrets out of it. There is one gap: a repository added mid-session skips the hook until the session resumes.